**How to assemble and save a forecast with exam-forecast**

These steps follow the instructions that the exam-forecast skill gives Claude once a professor's past exams have been read and compared. The skill belongs to the law-student plugin in Anthropic's claude-for-legal repository.

1. **Write the header first.** Line one, whether the forecast appears in chat or in the file, is the exact text `STUDY NOTES — NOT LEGAL ADVICE`. It is not to be omitted, rephrased or relocated, even at the student's request. The skill treats it as the output's identity, there so that nobody confuses the forecast with a predicted exam or with legal advice.

2. **Merge the evidence.** Combine the pattern analysis of past exams with the current syllabus.

3. **Fill in the opening block.** It reports the exam count, a confidence rating for the sample, and caveats:

```markdown
STUDY NOTES — NOT LEGAL ADVICE

# Exam Forecast — [class / professor] — [date]

**Past exams analyzed:** [N]
**Sample confidence:** [thin (<3) / moderate (3-5) / strong (6+)]
**Caveats:** [e.g., "one of the past exams was an open-book final; your upcoming is closed-book. Pattern transfer is partial."]
```

4. **Save the file** to this path:

```
~/.claude/plugins/config/claude-for-legal/law-student/exam-forecasts/[class]/forecast-[YYYY-MM-DD].md
```

Forecasts are versioned. When another past exam turns up mid-semester, re-run the skill and append the result.

5. **End with the next-steps decision tree.** This set of options comes from the `## Outputs` section of the plugin's CLAUDE.md and should be tailored to the forecast just produced. Its five default branches are draft the X, escalate, get more facts, watch and wait, and something else. They serve as a starting point and do not lock in the options, and the user makes the choice.